Two requests reach the developer of a car-repair assistant on the same day. Mechanics want searches to use only the manufacturer's manual site, and they want the agent never to open a certain ad host. Her first draft puts both rules into one tool's settings.

Claude Managed Agents offers two settings on a `web_search` or `web_fetch` entry in the `configs` of `agent_toolset_20260401`. `allowed_domains` names the only hosts the tool can reach, and `blocked_domains` names hosts it cannot reach. They are mutually exclusive on the same entry, so her draft has to change. Because each tool carries its own list, search can take an allow-list while fetch takes a block-list:

```json
"configs": [
  {
    "type": "web_search",
    "name": "web_search",
    "enabled": true,
    "allowed_domains": ["docs.example.com"]
  },
  {
    "type": "web_fetch",
    "name": "web_fetch",
    "enabled": true,
    "blocked_domains": ["ads.example.com"]
  }
]
```

The search list does not restrict fetching, and the fetch list does not filter search results.